**`traces/<id>_rep<k>.json`**

`traces/<id>_rep<k>.json` is the transcript file for one repetition of one eval case in the `/claude-api hillclimb` workflow, which improves a Claude-powered app against a fixed eval. It holds the verbatim conversation as a JSON list of `{role, content, thinking?, name?}` turns, where `thinking` and `name` are optional. The `role` is one of `system`, `user`, `assistant`, `tool_call` or `tool_result`. Rep 0 of case `case_17` in the baseline run, for example, is stored at `baseline/traces/case_17_rep0.json`.